**Q: Where do I get the skills my company published? New to Claude, on a Team plan.**

On Team and Enterprise plans, you install organization skills from your organization's directory:

1. In Cowork, click "Customize" in the left sidebar. If you have the new look, it's called "Explore."
2. Click the "+" button to open the directory.
3. Click the Skills tab.
4. Find the skill you want and click "Install."

If the skill turns out to be one you rarely need, toggle it off. That removes it from your sidebar, but the skill stays in the directory, so you can re-enable it later.